A product counsel in a hurry types "just draft a full policy" and expects a complete document on AI use. The policy-starter skill in the ai-governance-legal plugin (Anthropic's claude-for-legal repository) tells Claude to push back: "A policy that tries to cover everything covers nothing. Which sections do you want? Here's the checklist." The checklist comes from the scope interview, where the user picks which sections the policy covers. One round of negotiation is fine, and so are two. The skill names drafting without scope as the failure mode. Once she picks, Claude sticks to her list. If she chose sections 1, 2, 3, 4, 5 and 9, it is told not to add section 6 on the grounds that "a real policy needs training."